**Claude Platform on AWS: what value goes in `external_key_id`, and can the KMS key live in another Region or AWS account?**

For an AWS KMS key on Claude Platform on AWS, `external_key_id` (the Workspace field that names its customer-managed encryption key, or CMEK) is the key's ARN. CMEK must be enabled for your organization to set it.

Another Region isn't allowed. Your organization's own key has to be a single-Region key located in the same Region as the Workspace. Another account is possible, with a restriction: a key outside the Workspace's AWS account can be attached only by updating an active Workspace, so it can't be supplied in the Create Workspace request. The field is write-once, meaning that an attached key can't be detached or replaced.